A slide in the sales deck for a supply-chain risk summarizer promises that clients can pick who holds their Claude safety data "on any cloud, generally available." The solutions engineer has to correct it before the pitch.

The capability is Enterprise Frontier Safeguards (EFS), and offering it to customers is in beta. That status holds on each of the five platforms that support it:

- Claude API
- Claude Platform on AWS
- Amazon Bedrock (bedrock-runtime)
- Claude Models on Google Cloud (Anthropic managed)
- Claude Models on Google Cloud (Google managed)

The slide should name these platforms and say beta. If a client asks what governs the vendor's use, the answer is the vendor's agreement with Anthropic, such as the Commercial Terms of Service and the Service Specific Terms. The vendor also needs Anthropic's approval before offering EFS.